**`organization.id`, `user.email` and `terminal.type`**

`organization.id` is the organization UUID that Claude Code adds to its OpenTelemetry metrics and events when the user is authenticated. `user.email` is the user's email address, taken from the sign-in or, in a cloud session, from the session's own credentials. Claude Code always includes these two attributes when they are available. `terminal.type` names the terminal, with values such as `iTerm.app`, `vscode`, `cursor` or `tmux`, and is always included when Claude Code detects it.